**Bundler project, never touched an AI API. What are the steps to get a reply from Claude?**

Four steps will do it with the Anthropic Ruby SDK. First, run `bundle add anthropic`, which pulls the gem from RubyGems into your project. Second, `require "anthropic"` in your file. Third, build a client with `Anthropic::Client.new`. Fourth, call `client.messages.create` with the model, a `max_tokens` value and an array of message hashes, each having a `role` and `content`. The call returns a message object, and Claude's answer is in `message.content`. Here the constant `Anthropic::Model::CLAUDE_OPUS_5_6` selects Claude Opus 5.6:

```ruby
require "anthropic"

client = Anthropic::Client.new
message = client.messages.create(
  model: Anthropic::Model::CLAUDE_OPUS_5_6,
  max_tokens: 1024,
  messages: [{ role: "user", content: "Hello, Claude" }]
)
puts(message.content)
```